**A disappointing result: switch models or not?**

Oskar, a game developer, gets a weak pathfinding fix from Claude Code and reaches for a bigger model, as he does whenever an answer disappoints him.

There is a cheaper question to ask first: did the model not know enough, or did it not try hard enough? Claude Code has two dials. The model determines capability, and the effort level signals how hard that model should work. A model that knew enough but tried too little has an effort problem, and so does one that knew enough but worked too hard.

Oskar should therefore raise the level with `/effort` and rerun, changing the model only if more effort did not fix the problem. If adjusting effort makes no difference and he is not already on the most capable model, that suggests his chosen model lacks the knowledge or capability for the task.